**Voice dictation and Remote Control: restoring them after gateway setup**

Voice dictation and Remote Control in Claude Code can be restored after an LLM gateway setup (an organization's proxy to the model provider) has blocked them. Log in with claude.ai, then unset the gateway variables that the feature checks:

* Voice dictation: unset the gateway credential.
* Remote Control, which pairs a live session with your account: unset the gateway credential and `ANTHROPIC_BASE_URL`.

With company sign-in, where you sign in to the gateway using your company account, both features stay unavailable.